Verifying and enriching memory between sessions is the work attributed to dreaming in the context of Claude Managed Agents. An explanation of how dreaming does this was given at Code w/ Claude 2026, alongside a walk through design considerations for memory architectures. The session that covered the two subjects together was called "Memory and dreaming for self-learning agents."